A brewery-automation team hosts its agent's environment on a server beside the fermentation controllers. The developer is looking for the calls that poll for work, report statistics and halt work, and cannot find them among the session methods.

For self-hosted environments in Claude Managed Agents (beta), these calls belong to a resource named environment work, nested under `environments`. The Python and TypeScript SDKs expose three methods:

```
client.beta.environments.work.poller
client.beta.environments.work.stats
client.beta.environments.work.stop
```

A worker class named `EnvironmentWorker` accompanies them. It comes from `anthropic.lib.environments` in Python and from `@anthropic-ai/sdk/helpers/beta/environments` in TypeScript. The factory `client.beta.environments.work.worker(...)` returns that same class. Managing the environment record itself uses the ordinary methods on `client.beta.environments`: `create`, `retrieve`, `update`, `list`, `delete` and `archive`. The SDK adds the header `anthropic-beta: managed-agents-2026-04-01` to calls under `client.beta.environments`.